# Default or No Default: How payroll-prep Handles Missing Policy

The anomaly rules of payroll-prep, a skill in Anthropic's Small Business plugin, treat gaps in information in two ways. Some gaps are filled by a default that must be disclosed, while others may not be filled by estimation at all.

**Where a default exists and the owner can override it**

A pay rate that changes mid-week leaves open which rate drives the overtime premium. The default is the week's weighted average rate, which holds unless the owner specifies otherwise. A week with two rates, shop and field for example, is also handled by weighted average, with a statement of the rates included.

In states with daily overtime, the owner's rule takes priority. If the owner has given none, weekly overtime is applied and that choice is made explicit. For a shift that runs past midnight, the hours are assigned to the start day unless the owner's policy says differently.

**Where no estimate is allowed**

The paid time off (PTO) balance works differently. When the skill checks whether PTO taken exceeds what is available, it uses the payroll source's own figure, either Gusto's `get_time_off_balances` or the policy balances in QuickBooks Payroll. Working out a balance from accrual rules is never permitted.

**What accompanies a default**

The skill instructs Claude: "Whenever a rule is assumed rather than stated, say which one was applied." A note such as "applied weekly overtime, no daily rule on file" lets an owner correct the assumption in five seconds, according to the rules. A bare total hides the assumption and gives the owner nothing to correct.